**How to install Eclipse JDT.LS by hand for the jdtls-lsp plugin**

The jdtls-lsp plugin gives Claude Code a Java language server, Eclipse JDT.LS. Its README covers one Linux package route, for Arch Linux. On every other Linux distribution, manual installation is required, and this guide walks through it.

Before starting, confirm that the machine has Java 17 or later and that the installation is a JDK (Java Development Kit). The plugin does not accept a JRE (Java Runtime Environment) on its own.

1. Download the server from the Eclipse JDT.LS releases page at https://download.eclipse.org/jdtls/snapshots/.
2. Extract the download to a directory. The path `~/.local/share/jdtls` is the example that the plugin's README gives, and the choice of directory is yours.
3. Create a wrapper script and name it `jdtls`. Place the script in your PATH, the list of directories in which the shell looks for commands.

Arch Linux users have a package available instead of these three steps. The server is in the AUR (Arch User Repository) and installs with one command:

```bash
yay -S jdtls
```

The name `jdtls` appears in both routes: it is the AUR package name, and it is the name that the manual wrapper script has to carry.